**Requesting auto mode's review when translating to Amazon Bedrock**

Getting Claude Code auto mode's server-side classifier review on Amazon Bedrock InvokeModel takes two steps from a gateway that receives Anthropic Messages requests. First, the beta values move from header to body: those that Amazon Bedrock accepts, including the one for the review, leave the `anthropic-beta` header and become an array in the request body. Second, the gateway leaves `safeguards` in the body and doesn't strip it. The array's field name uses an underscore, `anthropic_beta`, unlike the hyphenated header.